**Letting a fleet take Claude Desktop updates later**

A logistics company's IT lead, Tomasz, wants the dispatch office to stay off brand-new builds of Claude Desktop until they have reached everyone else. So far he has tracked release dates in a spreadsheet and decided by hand when to update.

For a third-party (3P) deployment like his, Claude Desktop v3.1623.0 (2026-10-20) added the `releaseChannel` setting. When Tomasz sets it to `staggered`, devices update to releases that Anthropic marks after those releases have fully rolled out on `stable`.

Two consequences come with that choice. Devices on `staggered` skip the releases in between the marked ones, and fixes reach them later. If a dispatcher is waiting for a particular bug fix, that machine gets it after machines on `stable` do.